In Anthropic's Small Business plugin, the hiring-screener skill gives three qualities for a decline sent to a job candidate: "Kind, prompt, honest. In that order." The message carries a clear no and thanks for the time the candidate spent, and nothing else. According to the skill, a decline does not need a reason, and it should not have an invented one. Its sample tells the applicant, "We're moving forward with other candidates for this one."